A developer who sees `600` in a SPIFFE workload's federation rule might read it as the validity of the JWT-SVID, the identity token that SPIRE issues. It actually describes the Anthropic access token returned when that JWT-SVID is exchanged for Claude API access, a token the SDK renews automatically. The rule field that holds this number of seconds is `token_lifetime_seconds`.